**`pgrep -fl "$HOME/.claude/remote/"` for Claude Desktop SSH sessions**

This command lists the Claude Code processes and the helper (`server`) processes that Claude Desktop's SSH sessions run for one user on a Linux or macOS remote machine. Log in to the remote machine as that user, then run it:

```bash
pgrep -fl "$HOME/.claude/remote/"
```

Claude Code entries look different on each system. On macOS, they show a path under `ccd-cli/`. On Linux, they show a version, such as `2.1.321-3fb3e65`.